**Switching off the `ultrathink` keyword in Claude Code**

Claude Code recognizes a keyword called `ultrathink`. Anyone who wants that keyword disabled can do it through the environment, on Claude Code v2.1.316 or newer, by assigning `1` to `CLAUDE_CODE_DISABLE_ULTRATHINK`. To have the keyword off on every run of `claude`, add the variable under `env` in a settings file such as `~/.claude/settings.json`:

```json
{
  "env": {
    "CLAUDE_CODE_DISABLE_ULTRATHINK": "1"
  }
}
```